Checking the exact signature of a method is a common step when writing Rust against Claude Managed Agents (beta). The relevant types start with `BetaManagedAgents`, and the route to agents is a pair of method calls on the client:

```rust
client.beta().agents()
```

Signatures for the Anthropic Rust SDK's methods are written out in `api.md`, a file inside the `anthropic-sdk-rust` repository under `github.com/anthropics/`.